Every night, a job written by Hannah at an engineering firm reapplies the desired Plugin configuration to her Claude Enterprise organization. She had started adding logic to skip any setting that was already correct, worried that a repeat write might disturb something.

For the Plugins API's Set Plugin Installation Setting endpoint, `POST /v1/organizations/plugins/{plugin_id}/installation_settings/{target}`, a repeat is harmless: when a target already holds a value of its own and the same value is written again, nothing changes. If a group's own setting is `required`, sending `{"installation_preference": "required"}` leaves it as it was.

The words "of its own" matter. A Plugin that is still inheriting its marketplace's default stops inheriting when the `organization` target is written, even with an equal value. Hannah's job also has to stay within 60 requests per minute per organization, a limit shared across Plugins API requests that create, change or delete something.